**Q: Our Anthropic federation rule shows `token_lifetime_seconds` as 3600. So every access token it mints lasts a full hour?**

Not always. `token_lifetime_seconds`, exposed by the `anthropic_federation_rule` data source in the Anthropic Terraform provider, is the lifetime in seconds of access tokens minted via the rule, but a cap applies:

`max(60, min(this value, 2 × remaining assertion validity))`

The cap depends on how much longer the assertion being exchanged remains valid. With your value of 3600, an assertion that has 300 seconds left gives min(3600, 600), so the cap is 600 seconds. With 20 seconds left, the inner result is 40 and the outer `max` raises it to 60. Reaching the full 3600 seconds requires at least 1800 seconds of remaining assertion validity.